A hands-free kitchen helper reads answers aloud to line cooks, and the pause before each reply is too long for questions like "Does this sauce freeze well?"

With adaptive thinking on the Claude API, Claude determines whether to reason, and prompt text can ask for less once an effort level, the main control over thinking, is chosen. For all turns, the system prompt can say:

```text
Thinking adds latency and should only be used when it will meaningfully improve answer quality, typically for problems that require multistep reasoning. When in doubt, respond directly.
```

For one turn, the user message can end with `Answer directly without deliberating.`

Cooks also scale recipes, so the model matters. On Claude Sonnet 5.6, asking for a direct answer can cause mistakes in multistep calculations. To reduce thinking on that model, the conversation should start with the system prompt text from the Claude Sonnet 5.6 prompting guide.